# Comparing Zoom CRC Room Scopes with Contact Center Address Book Scopes

The granular OAuth scopes reference in the Zoom plugin (part of Anthropic's knowledge-work-plugins repository) lists the scopes that Zoom API endpoints need. Setting managed Cisco/Polycom rooms from Conference Room Connector (CRC) beside Contact Center address books shows what the two products share and where they part.

| Operation | CRC managed room | Contact Center address book |
|---|---|---|
| Get | `crc:read:room:admin` | `contact_center:read:address_book:admin` |
| List | `crc:read:list_rooms:admin` | `contact_center:read:list_address_books:admin` |
| Create | `crc:write:room:admin` | `contact_center:write:address_book:admin` |
| Update | `crc:update:room:admin` | `contact_center:update:address_book:admin` |
| Delete | `crc:delete:room:admin` | `contact_center:delete:address_book:admin` |

**What is the same.** Both columns follow one layout of four colon-separated parts, running from product prefix to action to resource to level. Both also give listing its own resource name, `list_rooms` in one case and `list_address_books` in the other.

**What differs in the prefix.** Room scopes start with `crc`, while address book scopes start with `contact_center`.

**What differs in the level.** Each room scope in the table has a twin ending in `:master`, such as `crc:delete:room:master`. That pairing holds for every CRC endpoint in the reference, across the Account, API Connector, Cisco/Polycom Rooms, Participant and Room Template groups. Address book scopes have no such twin in the reference, which lists them at the `:admin` level only.